**Q: When Claude Code is "gathering context," what is passing between it and the model?**

Gathering context is the step of Claude Code's agentic loop (its cycle of collecting context, acting and verifying) that follows your prompt. During this step Claude Code interacts with the model, and the model's reply takes one of two forms. It can be text, or it can be a tool call, meaning a request to use a capability such as reading a file or searching the web. The model returns the tool call, and Claude Code is the part that can execute it. Through this exchange Claude collects what it needs to work on your task.